**`multiagent_20261001` as the target of a migration**

`multiagent_20261001` replaces the older `coordinator` type on a Claude Managed Agents (beta) agent when the complete `multiagent` block is sent in a single `agents.update()`. Old `agents` entries move to `subagents.predefined_agents` in the same forms, and an advisor entry becomes the `advisor` member. Because a type change swaps out the entire block, omitted members fall back to their defaults. In this Python block, `reviewer` is a stored agent, `advisor_model` holds the advisor's model, and workflows are kept off:

```python
multiagent = {
    "type": "multiagent_20261001",
    "subagents": {
        "type": "enabled",
        "predefined_agents": [reviewer.id, {"type": "self"}],
        "inline_agents": {"type": "disabled"},
    },
    "advisor": {"type": "enabled", "model": advisor_model},
    "workflows": {"type": "disabled"},
}
```